A Claude Managed Agents webhook endpoint should return 2xx once it has either handled an event or decided to ignore it. Any other response triggers a retry, and about 20 consecutive failures auto-disables the endpoint. The Linear bridge quickstart in anthropics/claude-quickstarts therefore logs and acks, instead of throwing, the Linear errors a retry cannot fix: no token for the organization, a revoked install or a refused token refresh, and an agent session that Linear has closed.